**Where to set `teammateMode` in Claude Code**

*An older Claude Code version left my teammate display choice in `~/.claude.json`. Is that dead now? Where should it live, and can I change it for just one run?*

The old value isn't dead: Claude Code still reads a `teammateMode` that older versions left in `~/.claude.json`. The key, which chooses whether agent team teammates appear in your main terminal pane or in split panes, can go in any settings file: user (`~/.claude/settings.json`), project (`.claude/settings.json`), local (`.claude/settings.local.json`), or managed.

```json
{
  "teammateMode": "auto"
}
```

For a one-off change, launch with the `--teammate-mode` flag, which takes precedence over the key for that session.